The rollout checklist at a regional theater group has three lines: connect Slack, merge the Terraform change, announce Claude to the box-office staff. The developer assumes that some default monthly ceiling on spending is already in place.

Claude Tag, which is Claude working in Slack, has no monthly limit of its own until someone saves one in claude.ai. The checklist therefore needs another line between the first and the second: check the Claude Tag spend limit, and save one in claude.ai if the group wants a cap.

The order matters for a newly connected workspace. Applying `settings = { enabled = true }` on the `anthropic_beta_claude_tag_slack_workspace` resource in Anthropic's Terraform provider turns Claude on in every channel that doesn't set its own value. The provider calls the Claude Tag API, a beta available only to Claude Enterprise organizations.